AI Fluency for Scientists (beta), offered on Claude Academy, sets three learning outcomes. By the end of the course, learners can:

- Get help analyzing sensitive data without sharing that data.
- Ask for answers they can check, with the code, the assumptions and the sources shown.
- Hand off a whole workflow and then test whether its result can be trusted.